Moving the prebuilt tools of a Claude Managed Agents agent to `permission_policy: {type: auto}` raises the question of whether tools from MCP servers, such as a Slack or GitHub connection, should follow. The recommendation is that they should not: they keep the policy under which a person reviews a call first. Nothing has to be set to get this, because `always_ask` is already the default for `mcp_toolset`.